AI Fluency for Scientists (beta), a Claude Academy course for life scientists, lists three abilities that learners have by the end. The first is getting help analyzing sensitive data without sharing that data. The second is asking for answers that can be checked, with the code, assumptions and sources shown. The third is handing off a whole workflow and testing whether the result can be trusted.